# Decision Guide: Choosing a Statistical Test in the Data Analyst Plugin

This guide follows the `statistical-analysis` skill that Anthropic ships in its Data Analyst plugin, part of the anthropics/knowledge-work-plugins repository.

**First, does the question call for a test?** A hypothesis test fits when you need to know whether an observed difference is probably real or could come from random chance. The skill's typical cases are an A/B test (is variant B actually better than A?), a before/after comparison (did the product change move the metric?) and a segment comparison (do enterprise customers really have higher retention?).

**Second, what are you comparing?**

| You are comparing | Data condition or typical use | Recommended test |
|---|---|---|
| Means of two groups | Normal data | Independent t-test |
| Proportions in two groups | Conversion rates, binary outcomes | z-test for proportions |
| Paired measurements | Before/after on the same entities | Paired t-test |
| Means of 3+ groups | Multiple segments or variants | ANOVA |
| Two groups, non-normal data | Skewed metrics, ordinal data | Mann-Whitney U test |
| Association between categories | Two categorical variables | Chi-squared test |

With two groups, the shape of the data separates two of the options: normal data points to the independent t-test, and skewed or ordinal data points to Mann-Whitney U.

**Third, is the sample large enough?** The skill warns that small samples give unreliable results even when the p-value is significant. For proportions, its rule of thumb is at least 30 events per group for basic reliability. Detecting a small effect, such as a 1% change in conversion rate, may take thousands of observations per group. When the sample is small, the skill tells Claude to state that plainly and to note that power to detect smaller effects is limited.